The Stop button in an app built on Claude Managed Agents might show "stopping" until the stream echoes the interrupt. If the session was paused at its budget when the user clicked, that echo does not come, and a label that depends on it never changes. The send itself is accepted, but the session ignores the event and it never reaches the stream. The event in question is `user.interrupt`, which otherwise appears first as queued and then as processed.